Setting up Claude Code for a new team of five, platform engineer Ravi wants several safeguards at once: checked file writes, checked shell commands, confirmation that tests and builds passed, and project setup at startup.

One configuration can hold all of them. The hook patterns reference of plugin-dev, a plugin in Anthropic's anthropics/claude-plugins-official repository, combines patterns for what it calls multi-layered protection and automation:

```json
{
  "PreToolUse": [
    {
      "matcher": "Write|Edit",
      "hooks": [{"type": "prompt", "prompt": "Validate file write safety"}]
    },
    {
      "matcher": "Bash",
      "hooks": [{"type": "prompt", "prompt": "Validate bash command safety"}]
    }
  ],
  "Stop": [
    {
      "matcher": "*",
      "hooks": [{"type": "prompt", "prompt": "Verify tests run and build succeeded"}]
    }
  ],
  "SessionStart": [
    {
      "matcher": "*",
      "hooks": [{"type": "command", "command": "bash ${CLAUDE_PLUGIN_ROOT}/scripts/load-context.sh"}]
    }
  ]
}
```

`PreToolUse` holds two entries with different matchers, `Write|Edit` and `Bash`, each with a prompt hook of written instructions. `Stop` has a prompt hook verifying tests and build, and `SessionStart` has a command hook that runs `load-context.sh`.